Signal, in the lead-finder skill of Anthropic's Small Business plugin, is evidence that something is happening at a company right now. It accounts for 40% of the lead score, and the skill's scoring guide calls it "the difference between a prospect list and a directory." The top rating of 10 goes to a new location, an expansion or a major permit filed, because the company is spending and its existing vendors may not scale. Hiring for a role related to what the owner sells rates 9, because the budget is already approved.